**A channel's Claude Tag settings have become a mess. How can I wipe them without losing what Claude remembers about the channel?**

Use a channel reset. It clears the channel's settings and keeps its sessions and its memory, which is what Claude retains about the channel between sessions.

Channel removal is the wrong tool for this job. It deletes the settings, sessions, and memory together, and there is no way to undo it. Removal fits two situations: you are retiring a Slack channel that used Claude, or you no longer need the channel's sessions or memory. Because you still want the memory, neither applies. If you work through the Claude Tag API, note that it is in beta and available to Claude Enterprise organizations only.